Permission prompts in Claude Code, Anthropic's agentic coding tool, changed in three ways in version 2.1.286. When several permission requests stack up, the prompt shows a count such as "2 of 5". The fetch, skill, file read, sandbox network, Claude in Chrome, workflow script and notebook edit prompts were restyled to match the look of file edit prompts. Bash, PowerShell and Monitor prompts show the command between dashed lines, also matching file edit prompts.